After finding signs in the `inference` audit events that a program other than Claude Code is using a developer's Claude apps gateway token, an administrator may want the gateway to turn such programs away. The gateway can reject most of them, though some can still get through, so the audit fields `user_agent`, `client_ip`, and `request_id_from_client` remain useful for detection. The setting to turn on for this rejection is `require_loaded_settings`.